A developer is building an internal dashboard for reviewing how insurance claim photos and notes get sorted into categories. One panel is meant to show the model's reasoning beside each decision. With Claude Haiku 5.5, the panel stays empty.

Claude Haiku 5.5 leaves thinking text out of Claude API responses by default, a changed behavior from Claude Haiku 4.5. Adaptive thinking, in which the model decides when and how much to reason, is still on by default, and only the text is omitted. To receive a summary of the reasoning, the request sets `thinking.display` to `"summarized"`. The dashboard can then read the `thinking` blocks, found by their `type` field, and fill the panel with summarized thinking. Prompt instructions asking Claude Haiku 5.5 to write out its reasoning should be removed.